The reason string `auto-disabled after sustained delivery failures` appears on a Claude Managed Agents webhook endpoint whose deliveries have failed continuously for a sustained period. Duration is the trigger, and the number of failed deliveries is not counted toward a limit. A single `2xx` response resets the window, so one flaky event cannot disable the endpoint. The disable is reversible from the Console, although events emitted during the disabled period are not replayed.